**Q: What do you actually build in the MCP part of the Claude Academy course "Claude with Amazon Bedrock"?**

You build a chatbot that runs in the command line (a CLI) and lets users chat with a set of documents. The purpose is to show how Model Context Protocol (MCP) clients and servers work together, and the hands-on format gives you practical experience with both sides of the MCP architecture. The finished system includes the CLI chat interface, document reading and editing capabilities for Claude, document mentions with `@doc_name`, command execution with `/command_name`, and a collection of fake documents held in memory.